**Documents, images and text in a deployment's user message**

Documents, images and text can all appear in the user message that a deployment, a configured instance of an agent, sends to a newly created session. Each has its own block attribute, named `document`, `image` and `text`, whereas the system message is text-only. The array holding these blocks is `content` under `initial_events.user_message`, which the `anthropics/anthropic` Terraform provider reports read-only through `anthropic_beta_deployment`.

```text
initial_events
  user_message
    content   (Attributes List)
      document
      image
      text
```